# A pairing session on the Claude Fable 5.2 upgrade

A newer engineer shared her screen to show the only line she had changed in a Python service that calls the Claude API:

```python
model = "claude-fable-5-1"  # Before
model = "claude-fable-5-2"  # After
```

"That's the correct first step," her colleague said, "but five things remain to review: history editing, model switches, computer use, the advisor and evals. This service has no router, no fallback and no computer use, so three apply. Who builds `messages`?"

"Our code does. It also shortens older turns."

"That counts as editing history. Claude Fable 5.2 returns a 400 error when a request fails the prefix check, which looks for changes to `system`, `tools` or earlier messages ahead of a thinking block. Since we assemble the array ourselves, run the test from the prefix check section of the Claude Fable 5.2 and Claude Mythos 5.2 migration guide."

She scrolled to the advisor tool, whose `model` still named `claude-fable-5-1`. "Can that stay?"

"No. Claude Fable 5.2 is now the executor, the model using the tool, and it accepts exactly two advisors: `claude-fable-5-2` and `claude-mythos-5-2`. Claude Mythos 5.2 is limited to organizations verified through Anthropic's verification programs, and we aren't one, so use `claude-fable-5-2`."

"And the evals? I planned to run them once."

"Run them at several effort levels. The effort parameter controls how deeply the model thinks, and on Claude Fable 5.2 it defaults to `high`. Begin the sweep there, then compare the other levels against that result."